# Design note: how Claude for M365 metrics describe the user's environment

The Claude for M365 add-ins for Office send metrics, counts with labels attached, to Anthropic. Several labels describe the surroundings in which the add-in runs, and they are coarse: ranges, bands, and short codes.

**Language.** In Word, the count of Claude's edits notes Office's menu language when the edit is to a list. Listed languages appear as two letters with no region; anything else becomes `other` or `unknown`. Other metrics, usage events, and traces and logs sent to Anthropic omit it.

**Office build.** Pressing Insert on a Claude-written draft in Outlook yields a build range in classic Outlook for Windows. That metric also gives the email's format (HTML, plain text, or not stated), the Office call that inserted the text or was refused, and a broad range for the time since Outlook last reported another open item, or that it hasn't since load. Usage events and traces lack these labels but include Office's version.

**Pane size.** The count of permission prompts shown gives the heights of the pane and conversation as pixel ranges, how much of the heading and buttons is visible, and the button layout. It flags more sensitive prompts: those showing a tool's input, carrying a security warning, or listing a destructive or security-flagged operation or a mailbox search. Prompt text is never included.

**Browser.** The family accompanies metrics for a database that is created, opens slowly, lacks its tables, or refuses to open, a page that stops using one until reload, and failed chat-history operations. The major version is added for refusals and pages that stop.

**Memory.** A conversation the browser couldn't copy into storage reports rounded RAM and the script memory limit in 1 GB bands. A chat refused for lack of room reports stored data in broad ranges. Byte counts never appear on metrics.